A help-desk automation vendor runs its Claude traffic on Amazon Bedrock. Its onboarding job is designed to fetch Anthropic's file of qualifying companies from the cloud side every time a new business signs up.

That file is the zero data retention (ZDR) eligibility list, which a company uses to check which of its customers (end customers) are eligible for ZDR. The design has two mistakes. First, the list requests work only on the Claude API, so a company on a cloud platform sends them from its organization on the Claude API. Second, the list should be downloaded once for each version, not once for each end customer, so the onboarding job should match new sign-ups against the saved copy.

If the vendor can't use the API, its Anthropic account team can send the list as a file. The vendor should ask for that version's ID as well.